**Identifying which External Storage to delete**

A delete request in the Claude API has to say which External Storage it targets, and two ID formats exist for that. The ordinary one is a string with the prefix `estrg_`. The other applies only through Claude Platform on AWS, to storage with a `provider_config.type` of `aws`, where the bucket ARN serves as the ID instead. Whichever format applies goes into `external_storage_id`, the path parameter of the beta Delete External Storage endpoint.